Phase 6 of the agent implementation workflow in Anthropic's Zero Trust for AI Agents guide is "Protect agent credentials." It calls for a distinct identity for each agent, backed by cryptographic authentication and hardware-rooted wherever possible, to contain the blast radius (the extent of possible damage) of credential theft. The guide warns that static API keys, embedded credentials and shared service-account passwords are among the first things an attacker with model-assisted code analysis will find, and says to treat them as already compromised.